A property manager's maintenance-request sorter uses Claude to label tenant emails as plumbing, electrical or general. Its developer has test prompts and a scoring function, and has opened an empty file to write a script that logs everything per test case.

That file can stay empty for now. Before anything new is built for hill-climbing (the `/claude-api hillclimb` loop of scoring an app on a fixed eval, changing it and re-scoring), the codebase should be searched for an existing runner or wrapper for this eval. One may already persist the fields required for each case: the full transcript, `model`, `usage` and the grade dict. The next step is to run the eval once, which confirms that it works and reveals the shape of its output. If a recent results file is handy, working from that file serves the same purpose.